Candidates on Bram's interview platform keep asking, "Can you hear me?" He decides to add two buttons to the Windows app, one to check the microphone and one to check the speakers, and he looks for the right calls among the mute and unmute methods without success.

The Zoom Video SDK for Windows puts these checks on their own helper, a singleton reached from the root SDK object with `GetAudioDeviceTestHelper()`. The name begins with a capital G, unlike `getAudioHelper()`, which handles muting and device lists. The Zoom plugin's singleton hierarchy guide in anthropics/knowledge-work-plugins gives both paths:

```cpp
sdk->GetAudioDeviceTestHelper()->startMicTest();
sdk->GetAudioDeviceTestHelper()->startSpeakerTest();
```

Bram connects the first line to his microphone button and the second to his speaker button. The same helper also has `stopMicTest()` and `stopSpeakerTest()` for ending each test.